**Finding out which call produced a bad reply**

When a customer of a travel chatbot complains about an answer, Nadia, the on-call engineer, matches timestamps in the logs to guess which API call was involved. She wants each log line to carry an identifier for the exact call.

The request ID serves that purpose, and the Anthropic Python SDK exposed it in three steps. Version 0.31.0 (2024-07-10) made the request-id header more accessible. Version 0.40.0 (2024-11-28) added a `._request_id` property to object responses, so the ID can be read from a returned response object:

```python
print(response._request_id)
```

Version 0.44.0 (2025-01-21) added a `request_id` getter for streaming. Nadia's chatbot streams some replies and fetches others whole, so 0.44.0 is the first version that gives her both the property and the getter.